**Any downside to attaching our own encryption key today?**

*Our EFS rollout checklist has "attach customer-managed key" as a quick step for Friday afternoon. Seems harmless, so I was going to click it and see.*

Give it more care than that, for two reasons. Attaching a customer-managed encryption key to a Claude Platform workspace is permanent, so there's no trying it out and reversing it on Monday. It also turns off some features.

Before you attach the key, check which features get turned off and compare that list with what the workspace relies on. This belongs in your planning for Enterprise Frontier Safeguards (EFS), which is in beta, rather than after the fact. On a workspace that already serves traffic, the key can take up to a day to take effect.